Some work with Claude comes up again and again, and a person may want it placed on a schedule. The feature that fits this need is the scheduling of recurring tasks in Claude Cowork. Cowork, described in the Claude Help Center as a way to collaborate with Claude on shared workspaces and long-running tasks, lets its users set such tasks to recur.